# Briefing: how the search-strategy skill runs a multi-source search

**Subject.** The search-strategy skill belongs to the enterprise-search plugin in the GitHub repository anthropics/knowledge-work-plugins. It tells Claude how to turn one natural language question into searches across a company's connected tools, which it calls sources. Names that begin with `~~`, such as `~~chat`, are placeholders for whichever tool is connected in that category.

**Flow.** The skill describes four stages. First, the user's query is decomposed into a query for each source: `~~chat`, `~~email`, `~~cloud storage`, Wiki and `~~project tracker`. Second, those queries execute in parallel. Third, the results are merged, ranked and deduplicated. Fourth, a synthesized answer is produced.

**Timing rule.** The skill's instruction on the second stage has no exceptions: "Always execute searches across sources in parallel, never sequentially." The target it sets is that total search time should be roughly equal to the slowest single source, not the sum of all sources.

**When a source cannot be reached.** A problem with one tool does not halt the search. If a source is unavailable, Claude is told to skip it, search the remaining sources and note the gap. Should `~~email` be unavailable, for instance, the other queries still run and the gap in email coverage is noted.

**When a source is rate limited.** The skill asks for three things in this case. Claude is to note the limitation, return results from the other sources and suggest retrying later.